**From a fresh clone to a built library**

A computer science student has picked his first open-source project, cloned it to his laptop, and now faces a folder of C# code with no idea how to get it compiling. The project is anthropics/anthropic-sdk-csharp, the GitHub repository of the Anthropic SDK for C#, which gives C# applications access to the Claude API.

The repository's CONTRIBUTING.md reduces setup to two scripts, run in this order:

```sh
$ ./scripts/bootstrap
$ ./scripts/build
```

Between them, these commands install the required dependencies and build the SDK. The student runs `./scripts/bootstrap` first, then `./scripts/build`, and ends up with a development environment in which he can start changing code.